Two developers at a travel agency are embedding Zoom Virtual Agent in different ways. Hiroshi wants his code to move from one campaign to another on its own, and Lucía is not using campaign mode at all. Each wonders which setting applies and whether it has to be filled in.

Two optional environment variables in the virtual-agent skill of the partner-built Zoom plugin for Claude cover these cases, both in the Web Embed Runtime group:

- `ZVA_CAMPAIGN_ID` is an optional campaign identifier for switching campaigns programmatically. It fits Hiroshi's case.
- `ZVA_ENTRY_ID` is an optional entry ID path for when campaign mode is not used. It fits Lucía's case.

Both developers look up their values in the same place: Virtual Agent campaign and entry settings are in the AI Management area of the Zoom admin portal.